**`session.error` after a session's model is retired**

`session.error` is the event that an existing Claude Managed Agents (beta) session reports on each new turn once its agent's model has been retired. The event's type in this case is `model_request_failed_error`. Sending another message doesn't help, because every new turn fails the same way. The session can't be repaired either: an existing session can't change its model. Update the agent to a supported model, then create a new session with the updated agent and continue the work there.